An API key passed to the client is not the only way to authenticate to the Claude API. Developers working with the Anthropic TypeScript SDK usually meet the key first, as the `apiKey` option of `new Anthropic()`, yet other authentication options exist and are covered in Claude Platform's Authentication guide. The option to search for by name in that guide is Workload Identity Federation.